**Q: How do I make `ant` hit a different URL when it's using the Anthropic-managed Google Cloud platform, and is there a catch?**

On Claude Models on Google Cloud (Anthropic managed), the `ant` CLI (1.43.0 or later) accepts a URL override through the `--google-cloud-base-url` flag or the `ANTHROPIC_GOOGLE_CLOUD_BASE_URL` variable. The ordinary `--base-url` flag and `ANTHROPIC_BASE_URL` variable aren't used on this platform.

The catch is that whatever address you set there is sent your Google token. A value left behind in a shell or script keeps redirecting requests and keeps receiving the token, so clear it once you no longer need the override:

```bash
unset ANTHROPIC_GOOGLE_CLOUD_BASE_URL
```